One feature or one fix is the amount of change a single pull request should carry in anthropics/claude-cookbooks, so a contributor with a new notebook and an unrelated bug fix would open two. After reviewers leave comments, the contributor is expected to deal with them promptly. Both requests come from the pull request guidelines in the Claude Cookbooks contributing guide, CONTRIBUTING.md.